How should a chat window lay out a Claude Sonnet 5.6 response that mixes answer text with summaries? It should follow arrival order, showing each piece where it appears in the Messages API response. Two kinds of block belong on screen: every `text` block, and each `thinking` block that is not empty. A developer may also write a request for progress updates (the model's notes between tool calls) into the prompt. This rendering rule applies after `display` has been set in the thinking configuration, since `thinking` blocks contain no text by default.